`new ByteArrayInputStream("content".getBytes())` turns a string's bytes into an `InputStream` that the Anthropic Java SDK can upload as a file. It becomes the `value` of a `MultipartField`, together with the name `document.txt` and the content type `text/plain`.

```java
FileUploadParams params = FileUploadParams.builder()
    .file(
        MultipartField.<InputStream>builder()
            .value(new ByteArrayInputStream("content".getBytes()))
            .filename("document.txt")
            .contentType("text/plain")
            .build()
    )
    .build();

FileMetadata fileMetadata = client.files().upload(params);
```

`client` is an `AnthropicClient`, and the upload returns a `FileMetadata`.